An app that wants to run its own code when a share starts or stops can hand two functions to the listener in the Zoom plugin's Windows Meeting SDK example, which is partner-built and published in Anthropic's knowledge-work-plugins repository. The start function gets a user ID (`std::function<void(unsigned int)>`), while the stop function has no parameters (`std::function<void()>`). Either may be left out, since each defaults to `nullptr`.

```cpp
g_shareEventListener = new MeetingShareCtrlEventListener(
    [](unsigned int userId) { startShareCapture(); },
    []() { stopShareCapture(); }
);
```

These types are named `ShareStartedCallback` and `ShareStoppedCallback`, and the `MeetingShareCtrlEventListener` constructor takes them.